Marta leads a design team whose templates were being republished as claude.ai artifacts. A colleague says he halted the move halfway, yet Marta sees a project that finished publishing after he did so, and she wonders whether his request worked.

The activity feed of Anthropic's Compliance API records such a request as `design_systems_migration_stop_requested`. This activity means that a member asked to stop a migration of Claude Design projects to claude.ai artifacts before it ended. She can have it fetched with a type filter:

```http
GET /v1/compliance/activities?activity_types[]=design_systems_migration_stop_requested
```

The late project is consistent with a successful stop. Once the request is made, the migration starts publishing no further projects, but it does not interrupt the ones it is already publishing, so those can still finish afterwards.